Priya manages the office at a small architecture firm and holds the Admin role on its Claude Team plan. A new drafter starts Monday, so she goes looking for where to pay for one more person, but she can't open the billing screen or buy anything.

Her role explains it. On a Claude Team plan, only Owners and Primary Owners can purchase seats, and only they can access Organization settings > Billing. Priya needs to ask one of them to make the purchase.

The Admin role still covers part of seat management. Admins and above can reassign seat types for members in Organization settings > Members. If a senior architect needs to move between a Standard seat and a Premium seat that the plan already owns, Priya can make that change herself.